Getting both individual events and the complete message for each turn takes three steps with a streaming tool runner (beta) in the Claude TypeScript SDK. First iterate the runner asynchronously to obtain each turn's stream, then iterate that stream for its events, and finally await `messageStream.finalMessage()` for the assembled message. In the code below, `runner` was built with `stream: true`, and the last line awaits the runner itself after the loops end.

```typescript
for await (const messageStream of runner) {
  for await (const event of messageStream) {
    console.log("event:", event);
  }
  console.log("message:", await messageStream.finalMessage());
}

console.log(await runner);
```